Sending requests from the Anthropic CLI (`ant`) to a host other than the default takes one setting, which can be given in two forms. On the command line it is the `--base-url` flag, and in the environment it is `ANTHROPIC_BASE_URL`. The environment form is skipped when `ant` 2.17.0 or later is run with the `--profile` flag.